**Could someone give me a curl command for listing Workspaces on the Claude API? Also, a colleague says the version header is mandatory here.**

This command calls List Workspaces, `GET /v1/organizations/workspaces`, on `api.anthropic.com`:

```bash
curl https://api.anthropic.com/v1/organizations/workspaces \
    -H 'anthropic-version: 2026-10-21' \
    -H "Authorization: Bearer $ANTHROPIC_API_KEY"
```

The key held in the `ANTHROPIC_API_KEY` environment variable is sent as a bearer token in the `Authorization` header. As for your colleague's claim, `anthropic-version` is an optional string header for this endpoint, although the command above includes it with the value `2026-10-21`. Because no query parameters are set, you get up to 20 Workspaces, with archived ones and the organization's default Workspace left out.